**Diagnosing a failed Zoom Cobrowse SDK test, question by question**

A Zoom Cobrowse SDK session links a customer's web page to a support agent by means of a PIN. The get-started guide in the Zoom plugin (anthropics/knowledge-work-plugins) lists four test problems, each with a check.

**Did the SDK load?** If not, verify that the SDK Key in the CDN URL is correct. The guide's customer example builds that URL as follows:

```javascript
loadJs(`https://us01-zcb.zoom.us/static/resource/sdk/${ZOOM_SDK_KEY}/js/2.13.2`);
```

The value here is the SDK Key, which is also the value of the `app_key` claim in the JSON Web Token (JWT) used for authentication. The API Key is a separate credential, meant for optional REST API calls.

**Did the PIN appear on the customer page?** A PIN that isn't showing is a reason to open the browser console and look for errors.

**Could the agent join?** Two conditions need confirming when the agent can't connect: the PIN that was entered is correct, and the session is still active.

**Did the connection fail?** Check that the pages use HTTPS, or a loopback host if this is development work. The rule behind the check is that HTTP is acceptable only for loopback or local development, while production must run over HTTPS. A setup that used HTTP on a loopback host therefore has to move to HTTPS for production.